Four response types cover the current Claude Skills API, the endpoints for creating and managing Agent Skills (folders of instructions, scripts and resources). That is a change from the beta selected by the `skills-2025-10-02` header, which defines one type for every operation, for example `CreateSkillResponse` and `GetSkillResponse`. For requests that leave the header out, the names to reference are `Skill` and `SkillVersion`, plus `DeletedSkill` and `DeletedSkillVersion`.